The two-run rule for row 10 placeholders in the Compliance API's daily Security posture check counts only certain runs. Such a placeholder stands in for the missing activity behind an attestation the endpoint showed, and it resolves after two runs in a row that do not show the attestation. A run that did not read the organization, for example after a 404 or calls that failed after retries, neither counts toward those two runs nor restarts them. The same holds for a run that shows `not_evaluated`.